**Automatic compaction in Claude Code subagents**

Automatic compaction works for Claude Code subagents, the specialized assistants that each run in a context window of their own. It triggers as the subagent's own context approaches the auto-compact window, the token count that determines when compaction starts. The `CLAUDE_AUTOCOMPACT_PCT_OVERRIDE` environment variable is not limited to the main conversation. It applies to subagents too.